# Slopes, Real Rates and Swap Spreads: Three Calculations in LSEG's `/macro-rates`

The `/macro-rates` command of the partner-built LSEG Financial Analytics Plugin runs seven steps: gather input, pull macro indicators, get the yield curve, decompose real rates, analyze swap spreads, add historical yield context, and synthesize the dashboard. Five LSEG tools supply the data: `qa_macroeconomic`, `interest_rate_curve`, `inflation_curve`, `ir_swap` and `tscc_historical_pricing_summaries`. Steps three to five share a pattern of a two-stage tool call, a computation and a judgment, but they differ in each detail.

| | Yield curve | Real rates | Swap spreads |
|---|---|---|---|
| Tool | `interest_rate_curve` | `inflation_curve` | `ir_swap` |
| Call sequence | list, then calculate | search, then calculate | list, then price |
| Target | the country's government curve | the currency | 2Y, 5Y and 10Y swaps |
| Tenors (maturities) | standard tenors | key tenors | 2Y, 5Y, 10Y |
| Computation | 2s10s, 3M-10Y and 5s30s slopes | nominal minus breakeven | swap rate minus government yield |
| Judgment | curve shape | accommodative or restrictive | financial conditions |

In the yield curve step, the command tells Claude to extract yields, compute three slopes (each the gap between yields at two maturities, such as two and ten years for 2s10s), and classify the shape of the curve. The real rate step subtracts breakeven inflation from the nominal yield and asks whether the resulting real rates are accommodative or restrictive. The swap step takes the government yield away from the swap rate at each of its three tenors, and those spreads inform an assessment of financial conditions. Only `inflation_curve` begins with a search; the other two tools begin with a list call.